A homework-help product has two switches in its chat window: one lets the tutor look things up online, and the other shows where each statement came from. Whenever a student flips either one mid-session, the long tutoring instructions and the conversation so far are processed from scratch.

This is expected with prompt caching in the Claude API. Toggling web search or toggling citations invalidates the system and messages caches. The cache is a prefix ordered `tools` → `system` → `messages`, and invalidating one level also invalidates what follows it. Enabling or disabling web fetch has the same effect on those two caches.

To keep the cached system prompt and history usable, the developer can decide at the start of a session whether web search and citations are on, and send the same choice with every request. If the switches stay, each flip costs the cached system prompt and messages.